**Q: I've been returning every MCP tool result as `JSON.stringify(result)` in a text block. That's the only way to send structured data back, isn't it?**

It isn't the only way, though it does work. The tool-design reference of the `build-mcp-server` skill, part of the `mcp-server-dev` plugin in the GitHub repository anthropics/claude-plugins-official, says that `JSON.stringify(result)` in a text block works. It then points out that the MCP spec has first-class typed output made of two parts: `outputSchema`, which declares the fields of a tool's result when the tool is registered, and `structuredContent`, which carries the typed data in the result that the handler returns. The benefit is that clients can validate the output. The reference also says to keep the text block alongside it as a fallback, because not all hosts read `structuredContent` yet.